**`API_TIMEOUT_MS`: the rule for each upstream type**

The safe minimum for Claude Code's `API_TIMEOUT_MS` depends on the upstream that a Claude apps gateway sends requests to.

- With a `provider: anthropic` upstream, set it above the longest time the upstream takes to send its first event.
- With every other upstream, set it more than 20 seconds above the longest time the upstream takes to return response headers.

A gateway older than v2.1.229 is the exception: use the `provider: anthropic` rule there, whichever upstream it has.